**Troubleshooting: Get Environment Returns HTTP 400 on the Claude API**

**Symptom.** A call to `GET /v1/environments/{environment_id}`, the beta Claude API endpoint that retrieves a single environment by its ID, answers with status 400 instead of the environment.

**Check the error code first.** This endpoint names two specific error codes, and they share the same HTTP status:

| Code | HTTP status |
|---|---|
| `claude_code_key_creator_not_member` | 400 |
| `organization_on_hold` | 400 |

Because the status line is identical for both, it cannot tell you which one occurred. The code is found in the response body, as the value of `error.details.error_code`. Print it like this:

```bash
curl https://api.anthropic.com/v1/environments/$ENVIRONMENT_ID \
    -H 'anthropic-version: 2026-10-21' \
    -H 'anthropic-beta: managed-agents-2026-04-01' \
    -H "Authorization: Bearer $ANTHROPIC_API_KEY" \
  | jq '.error.details.error_code'
```

**If neither code appears.** Get Environment, like any Claude API method, can also return the general HTTP errors, so these two codes are not the complete list of possible failures. Read the status and the whole response body.

**Compare your request with a known form.** Confirm these points:

1. The path ends in one string value, `environment_id`. It is the endpoint's only path parameter, so an unset `$ENVIRONMENT_ID` variable leaves the URL without it.
2. The version and beta headers match Anthropic's examples. Those send `anthropic-version: 2026-10-21` together with `anthropic-beta: managed-agents-2026-04-01` on the direct API, on Claude Platform on AWS and on Google Cloud (Anthropic managed) alike.